Timebase Atlas is a plugin listed on the Claude marketplace at claude.com/marketplace/plugins/timebase-atlas. Its listing calls Timebase Atlas "the knowledge model for industrial data" and describes it as a knowledge graph. According to that description, the graph takes tags, rows and topics from across a plant and turns them into a model that both people and agents can reason over.